**Beginner here. If I loop over a sessions list call in the Claude Python SDK, do I only get the first page? Same question for TypeScript.**

You get every session in both languages. The SDK provides an auto-paginating iterator that follows `next_page`, the cursor for the next page of results, on your behalf. In Python, a plain `for` loop does it:

```python
for session in client.beta.sessions.list():
    print(session)
```

TypeScript uses `for await`:

```typescript
for await (const session of client.beta.sessions.list()) {
  console.log(session);
}
```

Both calls sit under `client.beta`, and the Sessions API for Claude Managed Agents is in beta. The iterator only moves forward, so going back a page requires passing `prev_page` as the `page` parameter yourself.